ChatGPT, Perplexity, Google AI, Gemini, Grok, Claude, and DeepSeek are the seven AI platforms on which a user can check a brand's visibility, meaning how the brand appears in AI-generated answers, from within Claude. The check becomes available by connecting OpenLens to Claude, according to the plugin's entry in the Claude marketplace, where Google AI and Gemini are named as separate items.